Some familiar companies cause trouble in a funding search because they are subsidiaries, have been acquired, or resolve only under a particular legal name. Warnings and alias notes for such companies are gathered in one place, together with `company_id` values for known alias mismatches that can be passed directly when a brand name does not resolve. That place is `references/sector-seeds.md`, the seeds file of the funding-digest skill in the S&P Global plugin.